Fourteen browser tabs are open on the laptop of a developer making a museum-shop product description writer. There are forum threads, old tutorials and a colleague's notes, all about instructing Claude. The app runs on one of Claude's latest models, and he wants a single page to rely on.

Anthropic's answer is "Prompting best practices," at https://platform.claude.com/docs/en/build-with-claude/prompt-engineering/claude-prompting-best-practices. Anthropic calls it the living reference and tells developers to start there.

It serves two needs at once. All the prompting techniques are covered in it, from clarity and examples through XML structuring, role prompting, thinking and prompt chaining. It is also the starting point for model-specific tuning guidance on Claude's latest models, which is his case. If one of those tabs is Anthropic's GitHub tutorial, written for Claude 3 models, this page overrides it wherever they disagree.